**Q: Which deal fields does the Small Business plugin read in HubSpot, Salesforce and Zoho CRM?**

Anthropic's Small Business plugin maps them in `small-business/shared/crm-of-record.md`:

- **HubSpot** Deals: `dealname`, `dealstage`, `amount`, `closedate`.
- **Salesforce** `Opportunity` object: `Name`, `StageName`, `Amount`, `CloseDate`, `NextStep`, `IsClosed`.
- **Zoho CRM** Deals: `Deal_Name`, `Stage`, `Amount`, `Closing_Date`.

The company behind a deal is found differently in each system. HubSpot uses the deal's associated company. Salesforce follows `AccountId` → `Account.Name`. Zoho CRM has `Account_Name`, which is a lookup field, so the skill reads `.name` from it to get the company name.